**Q: Am I right that Canopy, the sample app in Anthropic's long-horizon coding agent demo, is fully serverless and kept in a single repo?**

Yes. The Canopy build plan in the archived anthropics/riv2025-long-horizon-coding-agent-demo repository specifies a full-stack serverless application structured as a monorepo, meaning one repository that holds every part of the project.

There are five parts. A shared package of Zod schemas defines the API contract. The frontend is a React single-page application (SPA) deployed to S3 and CloudFront. The backend consists of Lambda handlers behind API Gateway, using its HTTP API type. Data is stored in DynamoDB with a single-table design. Finally, an AWS CDK (Cloud Development Kit) stack defines all of the resources.